Peeking into the folder where an escape-room company's puzzle-design agent keeps its ideas, a developer spots a hidden file that nobody on the team wrote. He is about to add it to the tidy-up job that clears stray files.

That file is `.anthropic-memory-store`, the marker held in every memory store directory of a self-hosted Claude Managed Agents session. The SDK worker, `EnvironmentWorker` in Python, TypeScript or Go, won't sync a directory whose marker is missing or altered. Syncing is what uploads the agent's changed files and brings remote changes to disk, so the puzzle ideas depend on it.

Never delete or edit the marker, and keep cleanup or formatting jobs away from it under `/mnt/memory/`. The worker removes the whole directory itself at session end. Memory stores in self-hosted environments are not available on Claude Platform on AWS or Claude Models on Google Cloud (Anthropic managed).